**Q: Suppose our AI security server is down when someone uploads a file on claude.ai. Which setting decides the outcome? I can't find a file-specific one.**

**Failure handling** decides it, and it is the same setting that your Inference hooks prompt checks use. File checks, in beta for Claude Enterprise organizations, send upload details to your server for an allow or deny verdict. When the server doesn't answer, **Failure handling** determines what happens to the upload.

Several other pieces are shared too. File checks call the same endpoint and use the same signing secret as prompt checks. Shadow mode, the rollout percentage and **Limit by role** also apply to file checks, so a change to any of them affects uploads as well as prompts.